A global food-delivery company's support assistant on Claude Sonnet 5.6 has reached the Scale tier and still runs out of room at dinner peaks. Its ceilings are 13,000 requests, 10,000,000 input tokens, and 2,000,000 output tokens per minute, shared with Claude Sonnet 5.5.

Claude API limits above Scale belong to the Custom tier. To get them, the company contacts sales through the Rate limits page in the Claude Console at `platform.claude.com/spending/rate-limits`.

The step differs on two platforms. On Claude Models on Google Cloud (Anthropic managed) and on Claude Platform on AWS, the company uses **Request higher limits** on that same page, if the option appears. On those two platforms the page shows **Custom tier** for every organization regardless of its actual usage tier, so the label alone doesn't mean higher limits have been arranged.